**Looking at the Claude Cookbook's cost comparison for its image zoom tool: was caching on, and could my client come in lower?**

Prompt caching was on for one side only. In the Chartography cost sample of 2026-07-19 for `claude-fable-5` and `claude-sonnet-5`, the runs with the zoom tool (which returns magnified crops that Claude requests) were measured with prompt caching. The no-tool runs were single uncached calls, since caching does not apply to one-shot requests. You could land a little lower on the zoom side: the loop's wrap-up call misses the cache, so an optimized client runs slightly cheaper than the reported means of 0.95 per question for `claude-fable-5` and 0.64 for `claude-sonnet-5` at its introductory price.